Assembled, a support operations platform, switched to Claude in 20 minutes during a critical competitor outage, according to Anthropic's case study of the company. It needed to change over quickly to maintain service for its enterprise customers. Co-founder John Wang described the move this way: "We moved all LLM workflows over to Claude in real time, which was huge for us because we could ride out a five to six hour outage without disrupting our customers." LLM stands for large language model.